**Retiring a hand-kept model spreadsheet**

Kwame runs an internal model picker for his company's developers. He keeps a spreadsheet noting where each Claude model is in its life and whether it can search the web or run code, and the sheet keeps going stale.

The `/v1/models` endpoint, which lists models, can feed the picker instead. Version 0.132.0 of the Anthropic TypeScript SDK (2026-10-07) added lifecycle stage fields and a lifecycle filter to `/v1/models`, and added `line` to model objects. The same release extended model capabilities with web search support, code execution support and the `disabled` thinking type. Version 0.135.0 (2026-10-15) then added `between_tools` to the thinking types in model capabilities.

Kwame upgrades to 0.135.0 to get all of these additions. His picker filters by lifecycle stage and reads each model's capabilities from the listing.